**Question:** I uploaded a new manifest for the Claude Office add-in to Microsoft 365 Admin Center and got no error. Why might it still not take effect?

**Answer:** Microsoft 365 Admin Center caches an Office add-in manifest by the combination of two XML elements, `<Id>` and `<Version>`. When you re-upload a manifest that carries the same version as one already deployed, the upload is silently ignored. No warning appears, so the absence of an error does not show that your changes were picked up. This applies to manifests generated with the claude-for-msft-365-install plugin, the admin tooling that configures the Claude Office add-in to call your own cloud. Compare the `<Version>` value in the new file with the one you last deployed, and raise it if they match.